# Timeline of a Zoom Component View Session

The stages below trace one embedded meeting built with Zoom Meeting SDK Web Component View, using the calls shown in the Component View skill of the partner-built Zoom plugin in anthropics/knowledge-work-plugins.

**Setup.** In the skill's React pattern, `ZoomMtgEmbedded` is imported from '@zoom/meetingsdk/embedded'. The client, typed as `ReturnType<typeof ZoomMtgEmbedded.createClient>`, lives in a `useRef` and is created a single time inside a `useEffect` with an empty dependency array. Another ref marks the div that holds the meeting, 100% wide and 500px tall in the example.

**Joining.** Beyond its required parameters, `client.join()` takes string credentials that depend on the situation: lowercase `password` when the meeting has one set, `zak` (the host's ZAK token) to start as host, `tk` (the registrant token) where registration applies, and `userEmail` for a webinar.

**Watching the connection.** The `connection-change` event reports `payload.state` as 'Connecting', 'Connected', 'Reconnecting' or 'Closed'.

**Adjusting appearance.** A virtual background involves three awaited methods, one to check support, one to apply an image and one to clear it:

```javascript
const isSupported = await client.isSupportVirtualBackground();
await client.setVirtualBackground(imageUrl);
await client.removeVirtualBackground();
```

**Exiting.** A participant departs with `client.leaveMeeting()`. Ending the meeting uses `client.endMeeting()`, which is host only. Whenever the connection state reads 'Closed', the skill's example handler logs `payload.reason` to show the cause.